Time saved on fixing compliance failures decided one customer's choice of vendor: it said the generated remediation instructions were a huge timesaver and picked the platform over competitors for that reason. Another customer called the instructions "significantly more intuitive", and customers also used the phrase "the bees knees". These comments appear in the Claude case study on Vanta, which treats the Claude-powered feature as a competitive differentiator.